In a monorepo for an airline meal-ordering system, the kitchen-display team keeps its agent instructions in `packages/kitchen-display/.claude/skills`. The team notices an odd pattern: the agent starts out unaware of them, yet now and then picks them up after opening files in that package.

Both observations match how Claude Managed Agents (beta) handles skills, the `SKILL.md` folders that give an agent specialist instructions. At session start, only the `.claude/skills` directory at the root of the mounted GitHub repository is scanned and announced. One located deeper, such as inside a package subdirectory, is left out of that announcement. Its skills can still surface once the agent reads files under that subtree.

If the team wants the agent told about a skill from the beginning, it moves the folder to `.claude/skills/<skill-name>/SKILL.md` at the repository root.